Marcus manages software developers who rely on AI agents to write code every day. He assumes the same approach will work for answering questions about company numbers, and is puzzled when the data team hesitates.

Under the heading "Data is not software", Anthropic's June 3, 2026 article on self-service data analytics with Claude explains the difference. The authors call the generative ability of large language models a double-edged sword: the mechanisms that produce creative solutions can also hallucinate erroneous output. Coding, they write, is an open-ended solution space that rewards model creativity, and documentation and tests act as natural guardrails against hallucination. Analytics is different. There is often only a single correct answer using a single correct source, and no deterministic way of proving that the answer is correct.